# Design Note: Why a Skill Description Is Short and Written as an Instruction

Two conventions govern the `description` field of an Agent Skills `SKILL.md` file: keep it brief, and phrase it as a command to the agent. Both make sense in light of how agents load skills.

**The loading model.** Agents control their context through progressive disclosure, which means reading a little about every skill at first and the rest only on demand. At startup, the `name` and `description` of each available skill are loaded, and nothing more. The full `SKILL.md` enters the context after a user's task matches a description, and the agent then follows the instructions inside.

**Consequence for length.** Every available skill contributes its description at startup, so the cost of wordiness adds up across many skills. A description that is too brief has the opposite problem of not covering the skill's scope. The usual balance is a few sentences, or at most a short paragraph. Apart from that guideline, the Agent Skills specification enforces a hard limit: a description cannot exceed 1024 characters.

**Consequence for voice.** At the moment an agent weighs a description, it is deciding whether to act. Imperative phrasing serves that decision by stating when to act. Compare two openings for a PDF skill:

```yaml
description: This skill does PDF form processing.
```

```yaml
description: Use this skill when the user needs to fill out a PDF form.
```

The first reports on the skill in the "This skill does..." pattern. The second follows the recommended "Use this skill when..." pattern and gives the agent a condition that it can compare with the task in front of it.